At a translation agency, glossary lookups requested by the agent sometimes sit unanswered. The backend does nothing until a webhook says that the session has gone idle, and only then runs pending lookups. The trouble began when the team turned on async tools, the Claude Managed Agents feature (beta, header `managed-agents-2026-04-01`) that lets an agent keep working while its tool calls run.

With async tools, the session stays `running` while other work continues. A `session.status_idle` event or a webhook for a given call might therefore never come.

The fix is to keep an event stream open and act on each tool call's own event. When `agent.custom_tool_use` arrives for an allowed glossary lookup, the backend starts it right away, continues reading the stream, and sends `user.custom_tool_result` once the lookup completes. It doesn't wait for `session.status_idle`.